**Scheduled deployments for Claude Managed Agents: release**

Scheduled deployments are a feature of Claude Managed Agents that Anthropic announced in its changelog on June 9, 2026. The feature was released in public beta, and the entry lists API as the account type it applies to. A scheduled deployment starts a new agent session on a cron schedule, so developers do not have to build or host their own scheduler.